`Content.Stdout` on a `CodeExecutionToolResultBlock` in the Anthropic Go SDK is present only when the result is not encrypted. An encrypted result, whose `Content.Type` is `"encrypted_code_execution_result"`, lacks it. `Content.Stderr` and `Content.ReturnCode` are there in either case, the same as on a `BashCodeExecutionToolResultBlock`.

```go
switch b.Content.Type {
case "code_execution_result":
    fmt.Println("stdout:", b.Content.Stdout, "exit:", b.Content.ReturnCode)
case "encrypted_code_execution_result":
    fmt.Println("exit:", b.Content.ReturnCode, "stderr:", b.Content.Stderr)
default:
    fmt.Println("error:", b.Content.ErrorCode)
}
```